**Q: Am I right that /seo-audit in the Marketing plugin for Claude goes beyond keywords and looks at technical issues and competitors too?**

A: That's correct. The /seo-audit command in Claude's Marketing plugin runs a comprehensive SEO (search engine optimization) audit with five parts. Keyword research is one. The others are on-page analysis, content gaps, technical checks and competitor comparison, so both of the areas you mention are included. The plugin's listing on claude.com suggests the command for uses such as assessing a site's SEO health and finding keyword opportunities. It is separate from /draft-content, the command in the same plugin that gives SEO recommendations along with the content it drafts.